**Q: We use `egress.mode: gateway` for self-hosted Claude Managed Agents on Kubernetes. The list has just our Git host and `api.anthropic.com`, both trusted names, so nothing can leak, right?**

Both entries can carry data out. Code in a sandbox can send data to any listed host that accepts uploads, and a Git host is one of those. Keep it only if your agents' commands need it.

Remove `api.anthropic.com`. These sandboxes don't need it, because your server makes the model calls. Leaving it listed opens a route, since code that brings a Developer API key of its own can send data out through that host. In gateway mode, list only the hosts that commands need.